**Breaking down usage and cost from Ruby**

Filtering or grouping Anthropic usage and cost reports by parent organization became possible in the Ruby SDK on 2026-11-09, with version 2.7.0. Reports organized by dimension had arrived earlier, on 2026-10-23, and their arrival turned the older reports into legacy ones. That earlier release was version 2.2.0 of the Anthropic Ruby SDK, which is also where message threads first became supported.